**Does a subagent get its own sandbox?**

No. When an agent delegates in a Claude Managed Agents (beta) multiagent session, the subagent uses the same sandbox, filesystem, and vault credentials as every other agent there. A test-writing agent and a reviewing agent therefore see the same files. Their conversation histories stay apart, because each agent's events go into a separate, context-isolated stream. That per-agent stream is called a session thread.